**Half a reply streamed in, then it stopped, and my Java `catch (PaymentRequiredException e)` block never ran. Is that an SDK bug?**

No. With linked billing in Claude Platform OAuth (beta), where a request is charged to a customer's linked Claude organization, a streamed `/v1/messages` reply can be cut after the Claude API has already sent HTTP `200`. The failure then arrives inside the stream as an `error` event. Its `error.type` is `billing_error`, and its `error.details.error_code` is `linked_organization_billing_unavailable`.

`PaymentRequiredException` is the Anthropic Java SDK's class for responses with status `402`, so it doesn't catch this in-stream error. The same is true of the `402` class in the other SDK languages. Keep your catch block for refusals that carry a real `402`, and handle the `error` event in the stream separately.